**Q: I picked "Continue, and don't ask again" in Claude Code after switching logins, thinking it applied to that one session. Now older sessions open with no warning. Can I undo it?**

The choice is wider than a single session. After you select **Continue, and don't ask again** in the "This session belongs to another account" dialog, your other sessions from the original sign-in can also share their history with your current account, and Claude Code shows no dialog for them. A conversation's history includes files Claude read.

To see the dialog again, open `~/.claude.json` and remove the `approvedAccountMoves` key. When the dialog returns, you can select **Change login** to use the original sign-in, or **Copy to … and continue** to work in a copy on your current sign-in.